**Telling whether a custom tool result is yours**

Can a client determine who wrote the result of a custom tool call? In Claude Managed Agents (beta) with async tools enabled, so that the agent works on during tool calls, only one case is certain: a result seen before the client's own submission isn't the client's. Once the client has submitted, the call ID alone identifies no author. The calling thread's stream holds no more than one result event per call, and for custom tools that event is `user.custom_tool_result`.